MCP (Model Context Protocol) can connect an enterprise chatbot to multiple databases across an organization. Databases are one example of the data sources that this open-source standard makes reachable for AI applications. Once the chatbot is connected to them, its users are able to analyze the organization's data using chat.